Paths that end up inside `/proc` or `/dev` need replacing when Claude Code rejects them as device or process files. Supply Claude with a different path, one that reaches neither directory. The refusal applies whether the path names such a file directly or only leads to one, and it appears as `Cannot use '<path>': it is or leads to a device or process file`, with your path in place of `<path>`.